Adding virtual background files to a Zoom account is a write, and removing them is a delete, each with a `:master` and an `:admin` scope. Uploads correspond to `account:write:virtual_background_files:master` and `account:write:virtual_background_files:admin`; deletions correspond to `account:delete:virtual_background_files:master` and `account:delete:virtual_background_files:admin`. The listing is found under Zoom Account in the Zoom plugin's granular OAuth scopes reference, part of Anthropic's knowledge-work-plugins GitHub repository.